**Invocation settings of `virtual-agent/ios`**

The `virtual-agent/ios` skill, part of the partner-built Zoom plugin in Anthropic's knowledge-work-plugins repository, covers Zoom Virtual Agent integration on iOS. Its front matter marks it as not user-invocable and lists five trigger phrases:

```yaml
user-invocable: false
triggers:
  - "virtual agent ios"
  - "wkwebview zva"
  - "support_handoff ios"
  - "zoomCampaignSdk:ready ios"
  - "wkusercontentcontroller"
```

Three of the phrases end in "ios". The remaining two begin with "wk": "wkwebview zva" and "wkusercontentcontroller".